Whether implied vol is rich or cheap relative to realized vol is the finding a reader sees at the top, ahead of the surface summary, the option pricing and the detailed comparison. The report also has to present a table summarizing the vol surface, a table of Greeks, the implied vs realized comparison, an assessment of the vol regime and recommended strategies. These contents and this ordering are specified by the LSEG Financial Analytics Plugin's `/analyze-option-vol` command.